**July 2025 on the Claude Platform: an annotated calendar**

Five dates in July 2025 changed what developers could do with the Claude API.

**July 3.** Search result content blocks entered beta. They were aimed at retrieval-augmented generation (RAG), in which an application retrieves material and Claude answers from it. A tool could now hand back search results carrying proper source attribution, and those sources were cited automatically in the response. Turning the feature on during the beta took the beta header `search-results-2025-06-09`.

**July 17.** Anthropic raised rate limits for Claude Sonnet 4 on the Claude API. Accounts with usage tier 1–4 rate limits received the increase at once and had nothing to do.

**July 21.** Three models were retired together: Claude 2.0, Claude 2.1, and Claude Sonnet 3. From that day, every request to any of them returned an error. Claude Sonnet 3 is easy to confuse with Claude Sonnet 4, whose limits had risen four days earlier, so read the version number carefully in old configuration.

**July 24.** Claude Opus 4 got its own rate limit increase on the Claude API, one week after Claude Sonnet 4. The terms were identical: the change was immediate for usage tier 1–4 customers, with no action needed.

**July 28.** An updated text editor tool shipped as `text_editor_20250728`. It fixed some issues from previous versions and added `max_characters`, an optional parameter that controls the truncation length when a large file is viewed.

Sorted by the work that they created, the two rate limit increases asked nothing of tier 1–4 customers, the search result beta and the new editor version were things to adopt by choice, and the retirement forced a change on anyone still calling those three models.